**Q: Where does the file or S3 exporter go in the collector config for Claude Desktop logs? And will the files contain only Claude's records?**

It goes in the logs pipeline. To store the OpenTelemetry logs from Claude Desktop on third-party (3P) in files, define the file exporter or the S3 exporter in your collector's configuration and list it with the exporters you already have:

```yaml
service:
  pipelines:
    logs:
      receivers: [otlp]
      exporters: [file/claude]  # plus your existing exporters
```

For S3, the entry is `awss3/claude` instead.

The files won't necessarily be Claude-only. They hold every log that the pipeline receives, so if other applications send logs through the same pipeline, their logs end up in the files too.